**Brand Voice plugin: archiving earlier guidelines**

The guideline-generation skill of Tribe AI's Brand Voice plugin tells Claude to check whether guidelines already exist at `.claude/brand-voice-guidelines.md` in the user's working folder before it saves new ones. If a file is there, Claude is to archive that previous version by renaming it, in the same directory, with today's date in the name:

```
brand-voice-guidelines-YYYY-MM-DD.md
```

The new guidelines are saved to `.claude/brand-voice-guidelines.md` after the rename.